**Our router fell back to a cheaper Claude model and now I see `model_binding_mismatch`. Did we corrupt the message history somewhere?**

No. Preserved thinking on the Claude API runs two checks on a replayed `thinking` block. The model check asks whether the current model can read blocks from the model that produced them. The prefix check asks whether the conversation before the block is unchanged. `model_binding_mismatch` belongs to the model check. It means the conversation reached a model that cannot read its earlier thinking, which happens on a downgrade, a cheaper-model route or a fallback. It is not a history edit, so it comes with no `pattern` and no header. Look at code that picks model ids per turn, or at your fallback and router logic.